`Authorization: Bearer <token>` is the header form for a short-term API key, a time-limited token for Claude Platform on AWS. The token comes from one of the token-generator libraries that AWS publishes for JavaScript, Python and Java, each of which reads AWS credentials through the standard provider chain. Permissions are required of the principal whose credentials generated the token: the same IAM permissions as principals that sign with SigV4, including the STS actions `sts:GetWebIdentityToken` and `sts:TagGetWebIdentityToken`, plus `aws-external-anthropic:CallWithBearerToken`.